To test new guidance for Claude's lesson-planning tools, a developer at a language tutoring app pushes the text and then asks a question in a Slack conversation that began that morning. Claude answers as if nothing had been edited.

The test used the wrong session. The tools are a Claude Tag Bundle, a named set of access with optional instructions. When those instructions are updated through the Claude Tag API (beta, restricted to Claude Enterprise organizations), sessions that are already running don't get the new text. It reaches only sessions that start after the update, so the developer should check in one of those.

The text has a condition of its own: it must follow the rules for Bundle instructions, so each draft should be checked against them before sending. Every channel and workspace with the Bundle attached shares the result.